The Fast Mode Node Example is a file in the scribe skill of the Zoom plugin, a Claude plugin kept in the partner-built section of Anthropic's knowledge-work-plugins repository on GitHub. It describes itself as a "minimal backend proxy for synchronous transcription": a small Node.js server that takes a transcription request from a caller, passes it to Zoom Scribe and returns the answer. It is built on three packages, `express`, `multer` and `jsrsasign`, imported at the top.

```js
import express from 'express';
import multer from 'multer';
import { KJUR } from 'jsrsasign';
```